**Q: Weird one. I only implemented `screenshot`, `left_click` and `type`, but since adding an `execute` hook the model tries `scroll` and `zoom`. I thought unimplemented tools were disabled automatically?**

Normally they are: in the Anthropic Python SDK's computer toolset, a tool your subclass of the beta class `BetaAbstractComputerToolset20260801` doesn't override goes to the API as `enabled: false`. Overriding `execute(context, name, input)`, the hook that handles every call, changes that. The SDK then treats every tool as served and offers the full set to the model. Turn off what your driver cannot handle with the `configs` constructor option:

```py
desktop = MyDesktop(backend, confirm=confirm, configs={
    "scroll": {"enabled": False},
    "zoom": {"enabled": False},
})
```

`MyDesktop` is your subclass and `confirm` your approval callback. List every other unserved tool the same way.